**How to identify "my team" with Common Room's manager-report skill**

Before it can report on a team, the manager-report skill in the partner-built Common Room plugin has Claude work out which team the user means. This lookup happens once per conversation. Teams are listed through the object type `Persona`.

1. Call `commonroom_list_objects` with objectType `Me`. The response gives the caller's `id` and `personas`.
2. List objectType `Persona` with a filter that matches teams managed by that id:

```json
{"type":"and","clauses":[{"type":"stringFilter","field":"managedBy","params":{"op":"eq","value":"<Me.id>"}}]}
```

3. Pass the returned ids as `filters.personaIds` in the analytics queries that follow. Sub-teams are included.
4. An empty result means that the caller manages no team in Common Room. Claude may then fall back to the team found in `Me.personas`, but only if the user says that team is theirs. Otherwise Claude asks which team they mean.

The scope of a query depends on the caller's role. According to the skill, a manager can query the teams they manage and the sub-teams beneath them, and a request for anything else is denied. When a request fails for that reason, Claude is instructed to say so plainly. Admins and owners face no such limit and can query any team.

An admin or owner who wants figures for the whole workspace uses a different route. Claude lists Personas with no filter and a limit of 1000, then passes every id whose `parentId` is null.